Fatima maintains build scripts and sometimes sees Claude Code halt on a command she knows is fine, showing a prompt that reads `Blocked by auto mode`. She wants a quick keyboard way to let it through.

Ctrl+X Y is the default for the keybinding action `permissionPrompt:allowBlocked`, which allows the command shown in that prompt. She should read the options before pressing it, because the approval can reach beyond a single run: when the prompt offers `always allow` or `allow for this session`, this action chooses that option. For a one-time approval, the separate action `permissionPrompt:allowBlockedOnce` (Ctrl+X O) picks `allow once`.

Both actions need Claude Code v2.1.345 or later. If she rebinds `permissionPrompt:allowBlocked` in `~/.claude/keybindings.json`, the binding goes in the `PermissionPrompt` context, with Ctrl or Alt on the first key.